# Who Can Set Up Single Sign-On for Claude, and What They Need First

Single sign-on (SSO) lets members of an organization log in through their company's Identity Provider (IdP), the service the company already uses to log in to third-party applications. Okta and Google Workspace are examples of such providers. Anthropic offers SSO to three kinds of customer: Claude Team plans, Claude Enterprise plans, and Claude Console organizations.

The role that is allowed to do the setup depends on the product. On a Team or Enterprise plan, the person must be an Owner or the Primary Owner. In a Claude Console organization, the person must be an Admin.

The right role is not enough, because the work also reaches into two systems outside Claude. The first is the DNS settings for the domain in the company's email addresses, where a record is published to prove ownership of that domain. The second is the IdP itself. Anyone who lacks permission to manage Claude or the company's DNS settings should contact the organization's IT Administrator.

Some planning comes before any configuration. Anthropic's guide "Important considerations before enabling single sign-on (SSO) and JIT/SCIM provisioning" should be read first. It helps an organization understand parent organizations, determine which setup path applies to it, and finish prerequisite steps, such as merging organizations. Once the role, the two kinds of access and these prerequisites are confirmed, the next stage is verifying the company's domain.